More than 540 hours saved in one month, across 29 tracked tasks, is one figure from a humanitarian organization's pilot of Claude. A second is an 88% average reduction in time across tracked tasks, measured in a midline survey of the 13 teams taking part. The organization reporting these numbers is Prosper Global, a global humanitarian organization featured in a Claude for Nonprofits case study.